Dynamic Client Registration and pre-registration are two of the three ways for an MCP client to have a client ID in the Model Context Protocol (MCP) authorization flow for HTTP-based transports, version 2026-07-28. With Dynamic Client Registration, the client sends `POST /register` to the authorization server and gets client credentials back. This mechanism is deprecated and retained for authorization servers that do not support the third option, Client ID Metadata Documents. A pre-registered client uses the `client_id` that it already has.